**What Anthropic added to the Claude Code CLI on May 11, 2026**

On May 11, 2026, Anthropic published a changelog entry about a new way to watch several Claude Code sessions from a single screen in the command-line interface. Two terms marked the release's status: the entry was tagged Beta, and the body text called the feature a research preview. The feature announced that day is named agent view.